**Q: I'm a new clinical professor getting ready to set up the legal-clinic plugin. What should I have worked out about privileged material before I start?**

Be ready to document the data-handling rules your clinic expects students to follow. The `cold-start-interview` skill in Anthropic's `legal-clinic` plugin (repository anthropics/claude-for-legal) lists five points for privileged and confidential material: what gets pasted into sessions, where outputs are stored, who has access, how long material is retained locally, and how student turnover affects access. This is one of the skill's four ethical preconditions, to be confirmed with the supervising attorney and the school's IT or ethics office. If it remains unresolved, Claude is told to flag that in the plugin config and note that students should not use the plugin on real client matters yet.